A developer paying $5 input and $25 output per million tokens for Claude Opus 5 on the Claude API can find lower per-token rates within the Opus family. At $4 per million input tokens and $20 per million output tokens, Claude Opus 5.5 and Claude Opus 5.6 both cost less. Prompt caching on those two models runs $0.20 per million tokens for cache reads, $5 for writes to the 5-minute cache and $8 for writes to the 1-hour cache.